The sponsorship lead at a drinks company must choose which multi-day music events to back next year, and she wants to see who plays at each one and how the events compare. Festivals are one of the four areas of the Viberate music data plugin for Claude, next to artists, tracks and charts. Three of its tools are named for festivals:

- `get_festival_chart`
- `get_festival_details`
- `get_festival_lineup`

By name, `get_festival_lineup` fits her question about performers and `get_festival_chart` fits the comparison, while `get_festival_details` rounds out the set. The plugin's Claude marketplace listing also shows a tool called `get_reference_data`, whose name is not tied to artists, tracks or festivals, and a search tool called `search_festivals`.